The build server for a museum's audio-guide app has the AWS CLI and cURL but no language SDK, and the team wants it to get one reply from Claude on Amazon Bedrock. cURL can sign the request to the `bedrock-runtime` endpoint itself, using AWS credentials exported into environment variables:

```bash
eval "$(aws configure export-credentials --format env)"

curl https://bedrock-runtime.us-west-2.amazonaws.com/model/global.anthropic.claude-opus-5-6/invoke \
  --aws-sigv4 "aws:amz:us-west-2:bedrock" \
  -u "$AWS_ACCESS_KEY_ID:$AWS_SECRET_ACCESS_KEY" \
  -H "x-amz-security-token: $AWS_SESSION_TOKEN" \
  -H "content-type: application/json" \
  -d '{
    "anthropic_version": "bedrock-2023-05-31",
    "max_tokens": 1024,
    "messages": [{"role": "user", "content": "Describe a sundial"}]
  }'
```

The first line fills those variables from the AWS CLI configuration. This call targets Claude Opus 5.6, a Covered Model, so the account must meet its data retention requirement beforehand. If the team moves to a model whose ID contains a colon, such as Claude Haiku 4.5 (`anthropic.claude-haiku-4-5-20251001-v1:0`), the server needs cURL 8.9.0 or later, which signs such a path correctly.